**Q: What format does the payroll run sheet come in if I haven't asked for anything special? Markdown?**

Not markdown. The payroll-prep skill in Anthropic's small-business plugin tells Claude never to default to a markdown file. Claude is to deliver the validated run sheet according to the owner's stored preference, which it finds under `Output preference` in the `## Business context` block, following the shared style guide rule in `../../shared/artifact-style.md`. The default is a visual artifact, an HTML page in the house style. The visual artifact is also what the skill uses when the stored preference is "Best for skill", because the run sheet is something the owner approves person by person.